`OTEL_LOG_TOOL_CONTENT`, set to `1`, makes Claude Code include tool content in the `tool.output` OpenTelemetry span event. Tracing must be enabled for it to work. It is disabled by default to protect sensitive data, and span attributes carry tool content under their own separate gates. Set it in the shell, user settings, or managed settings; project and local settings are ignored apart from off values.

```bash
export OTEL_LOG_TOOL_CONTENT="1"
claude
```